**Permission mode**, an option in the input box's **+** menu at claude.ai/code, sets how a Claude Code cloud session asks for approval. It offers three modes. Auto has a classifier review Claude's actions and appears unless the organization turns off auto mode. Accept edits lets Claude run most shell commands and make most file edits without asking. Plan has Claude propose an approach and wait for your approval before editing files. Manual and Bypass permissions aren't offered in cloud sessions.